**A parser that discards a good token**

A command-line coding assistant streams claude-opus-5-6 output and is deployed on several clouds. Its parser keeps a refusal's retry token only if a companion flag is also present, and it looks for a token only on the first attempt.

Both assumptions are wrong for fallback credit, the Claude Platform beta (`fallback-credit-2026-07-01`) in which a retry on a fallback model redeems a refusal's token. In a stream, `fallback_credit_token` and `fallback_has_prefill_claim` arrive in the final `message_delta` event, so that is the event to read. On some cloud platforms, `fallback_has_prefill_claim` can be missing while the token has a value. The parser should test the token on its own and treat an absent flag as a separate case.

A retry can be refused as well, and that refusal can return a new token. The same parsing should therefore run on every attempt.